An orchestra's claude.ai administrator has received an address for the sheet-music inventory server and asks where to paste it. The server sits behind a Claude Enterprise MCP tunnel, so it is added as a custom connector by an Owner (Owner or Primary Owner):

1. In claude.ai, open **Organization settings > Connectors** and click **Add** or **Add connector**.
2. Pick the custom connector option, and select **Web** if the dialog asks for a type.
3. Enter the connector URL, check or enter the name, and choose the authentication settings.
4. Keep **Tunnel OAuth configuration** off and click **Add**.

One check comes first. These standard steps may not apply when the server's OAuth authorization server is inside your network or its source-IP allowlist blocks Anthropic. Depending on the route and metadata in place, the Owner may need to set up OAuth sign-in or set the Tunnel OAuth configuration instead.